An early-shift plant coordinator sets a phone alarm to remind himself to ask Claude for the same production recap every morning. He would rather have it waiting when he arrives, but expects that automation requires help from IT.

Claude scheduled tasks handle this, and users set them up themselves. A scheduled task is a saved prompt that Claude runs automatically on a schedule. There are two ways to create one:

- Give a prompt and pick a schedule under Scheduled in the sidebar.
- Ask Claude in natural language.

A phrase like "every day at 6am" is enough, and most scheduled tasks get created that way. The coordinator can type his usual recap request and add that phrase. If the recap depends on files on his computer, Claude can reach them only while the Claude desktop app is open.